Quinbook is a plugin listed in the Claude marketplace. It connects Claude to a user's quinbook ticketing system so that the user can talk to that system in plain language. The plugin makes six areas of the system available to Claude as tools: bookings, slots, calendar, contacts, coupons, and cart/order operations.